**Q: Does Medidata have anything that plugs into Claude? What does it actually do?**

Yes. Medidata is listed as a plugin in the Claude marketplace on claude.com, where its page carries an "Add to Claude" link. According to that listing, Medidata's MCP provides tools in two groups. The first, Platform Help, lets users query Medidata's platform documentation for answers about products like Rave EDC, Data Connect, and Clinical Data Studio. The second, Predictive Site Ranking, is meant for Intelligent Trials customers and helps them predict, during protocol planning, which clinical trial sites align with their enrollment goals. One group answers product questions, and the other supports the choice of trial sites.